**Claude Opus 5.6 is cheaper per token than Claude Opus 4.5, so my bill drops by the same proportion, right?**

Don't count on that. The per-token price is lower than on Claude Opus 4.6, Claude Opus 4.5 and Claude Opus 4.1, but identical text can take more tokens on Claude Opus 5.6.

Your Messages API requests need changes too. Coming from any of those three models, thinking is always on, and Claude Opus 5.6 rejects thinking budgets as well as the sampling parameters `temperature`, `top_p` and `top_k`. Code from Claude Opus 4.5 or Claude Opus 4.1 has one more item: prefill, meaning ending `messages` with a prefilled assistant turn, is rejected. These are among the changes, and each starting model has its own checklist.